Under the customer-inquiry-intake skill in Anthropic's Claude for Manufacturing plugin, a constraint violation counts as a hard disqualifier, which stops the automated sequence with a no-bid recommendation, only if it can be determined from stated facts. Anything that rests on a missing field is a scoring input for the bid/no-bid recommendation in step 6, because "A disqualifier inferred from a blank is a guess." Softer concerns, including tight but achievable tolerances, an awkward material or a date that looks difficult, also carry forward as scoring input rather than stopping the flow.